A test case in a Claude app eval fails on its first attempt, is re-run, and passes. By default it should be scored as a fail, though the eval's owner can choose differently, and both attempts add to the cost total. Settling this in advance, including whose grade, transcript and usage get recorded, gives the runner explicit case-retry semantics, which any runner able to re-run failed cases needs.